A custom widget in Claude for iOS (beta on Pro, Max, and Ultra) loses its saved data when an app it uses is disconnected or that app's connector is turned off. A widget that gets the app's content from a scheduled task loses its data if Claude also listed that app in the widget. The task keeps running, and its last content comes back after the user connects again and opens the Claude app.